Stopping an Anthropic OpenTelemetry destination from exporting prompts, responses, and tool inputs and outputs takes an explicit setting in Terraform. Deleting the line that selected `content` has no such effect, because the destination holds on to whatever value it already has. With the Anthropic Terraform provider, write `content_mode = "metadata_only"` in the `traces` argument of the `anthropic_beta_telemetry_destination` resource.

```terraform
resource "anthropic_beta_telemetry_destination" "example_beta_telemetry_destination" {
  endpoint_url = "https://gateway.example.com"
  workspaces   = { all = {} }
  traces       = { content_mode = "metadata_only" }
}
```